**Why did Claude Code exit at startup under the TypeScript Agent SDK?**

On a known startup failure, Claude Code doesn't exit silently. It first writes an `SDKResultMessage` whose `subtype` is `"error_during_execution"`, and that message says why it would not start. An app using the TypeScript Agent SDK at v0.3.274 or later reads the cause from the result's `startup_failure_reason` field, which applies to known startup failures.